The `store` section holds the database settings of a self-hosted Claude Managed Agents server, and all of them except `store.backend` apply only when `store.backend` is `postgres`. The PostgreSQL-only group consists of:

- the connection strings `store.database_url`, `store.control_database_url`, `store.listen_database_url`, and `store.migrate_database_url`
- `store.migrate_grant_to`
- `store.pool_max_conns` and `store.event_poll_interval`
- the credential encryption settings `store.credentials_encryption_key`, `store.allow_unencrypted_credentials`, and `store.credentials_encryption_keys_retiring`

The backend's default is `memory`, where none of these apply.